How long can a self-made certificate authority (CA) stay on a Claude Enterprise MCP tunnel? It lasts 5 years, but the time to swap it comes sooner. The replacement has to happen more than 90 days ahead of the expiry date, so a CA with 60 days left is already overdue. These numbers apply to the CA that you generate with OpenSSL for one tunnel and hand to the setup component, which is the certificate option known as "Your own CA".